**Pointing an MCP tunnel at an internal host and port**

To tell a Claude Enterprise MCP tunnel that a server listens on port 8080 of `docs-mcp.example.corp`, write a single line that pairs a short name with a scheme, host, and port:

```yaml
docs: http://docs-mcp.example.corp:8080
```

That line is called a route. Nothing follows the port, because the URL must match `scheme://host:port` without a path. Build the name on the left from lowercase letters, digits, and hyphens only. Every tunnel stack must have one or more routes.